**What goes in the `workflow_run.status_ended` handler? We maintain both a Python and a TypeScript client for Claude Managed Agents and want them to match.**

Two statements in each language. In Claude Managed Agents (beta), `workflow_run.status_ended` marks the end of a dynamic workflow run, so remove its ID from your set of open runs and report `event.workflow_run_id` along with `event.result.type`.

Python:

```python
case "workflow_run.status_ended":
    open_runs.discard(event.workflow_run_id)
    print(f"Run {event.workflow_run_id} ended: {event.result.type}")
```

TypeScript:

```typescript
case "workflow_run.status_ended":
  openRuns.delete(event.workflow_run_id);
  console.log(`Run ${event.workflow_run_id} ended: ${event.result.type}`);
  break;
```

Both clients then continue reading the stream; the TypeScript `break` leaves only the `switch`. The agent takes a turn on the run's ending notice and may start another run, so the work is done at a `session.status_idle` with `end_turn` and no run open.